**`spring-ai-starter-mcp-client` and `spring-ai-starter-model-anthropic`**

`spring-ai-starter-mcp-client` and `spring-ai-starter-model-anthropic` are the two Maven dependencies required by the Java Spring AI example client for the Model Context Protocol (MCP), a chatbot that uses Claude. Both are declared in `pom.xml`, and both carry the groupId `org.springframework.ai`:

```xml
<dependency>
    <groupId>org.springframework.ai</groupId>
    <artifactId>spring-ai-starter-mcp-client</artifactId>
</dependency>
<dependency>
    <groupId>org.springframework.ai</groupId>
    <artifactId>spring-ai-starter-model-anthropic</artifactId>
</dependency>
```